**Q: Anthropic published a six-step recipe for porting code with Claude Code. I gather it's meant as a starting point rather than something to follow exactly. Correct?**

Correct. The July 16, 2026 article "How Anthropic runs large-scale code migrations with Claude Code" lists this first among its best practices: "Don't follow this guide blindly." Anthropic's reason is that each migration is different. It advises treating the guide as a starting point and planning your specific migration with Claude before committing to it. The article also says every run taught the team something the previous one didn't, and that your next migration will likely teach you things the guide can't.